**Rows with no real name**

An Owner at a design agency exports Claude Enterprise spend for the quarter and finds several rows labeled "Private project." He wants to know which client work they represent.

That label is expected. The Spend by tag page (Organization settings > Spend > Usage > Spend by tag), which reports spend by project and by project tag, hides the names of private projects both on screen and in its CSV export. For classic projects, the real names still appear in the Analytics dashboard, the Analytics API and the Compliance API, so he can look there.

Projects on the new version of projects, which is in beta, follow their own rule: Spend by tag shows them as "Private project" unless the whole organization can open them.